A data engineer is building a nightly job that loads her company's on-chain activity into an internal dashboard, and she needs to know which fields she will receive before designing the table. Her company keeps its blockchain accounting in TRES Finance, and the matching export is the Transaction Ledger report (API type `BASIC_RAW_TRANSACTIONS`). Feeding downstream systems is one of the uses that the TRES Finance Report Catalog lists for it.

The report's key columns are Timestamp, Sender Address, Receiver Address, Token Amount, Fiat Value, Classification, Chain, TX Hash, Wallet Name, Sub Type and Is Internal. These give her the parties, the amounts and the chain for each transaction. The catalog's other listed uses are daily transaction monitoring, sharing transaction data with external parties and filtered ledger exports.